A CMEK key, meaning a customer-managed encryption key like one held in AWS KMS, stays in place for good once Claude puts it to use. On Claude Platform that moment comes when the key is attached to a workspace; on Claude Enterprise it comes when the key is added to the organization. From then on you can neither remove the key nor substitute another. Deleting the key has a further cost: Anthropic can't recover the data that the key protects.